**`open_telemetry=False` in the Anthropic SDK**

`open_telemetry=False` turns OpenTelemetry spans off for one Anthropic Python SDK client. Spans are on by default, and one reason to disable them is that another library already traces the SDK.

```python
quiet_client = Anthropic(open_telemetry=False)
```

The environment variable form is `ANTHROPIC_OPEN_TELEMETRY=false`. Other languages name the option `openTelemetry` (TypeScript, Java, PHP), `OpenTelemetry` (C#), `option.WithoutOpenTelemetry()` (Go) and `.open_telemetry(false)` (Rust).